**Q: I heard that TTLs replaced list-changed notifications in MCP. Should I rip the notification code out of my server?**

TTLs didn't replace them. In the Model Context Protocol proposal SEP-2549 (created 2026-04-09, status Final), the `ttlMs` time-to-live and server-push notifications are complementary, and a server has two options:

- It MAY provide `ttlMs` without advertising `listChanged: true` in its capabilities. The client then relies entirely on the TTL.
- It MAY advertise `listChanged: true` and provide `ttlMs`. The client can use the TTL to avoid unnecessary refetches between notifications, and a notification acts as an immediate invalidation signal.

Keeping your code therefore preserves immediate invalidation. Authoritative requirements are in the current MCP specification, since SEP-2549 is a historical record.